**Q: I'm new to our Claude Team plan. Am I right that asking Claude to run code or work through files can eat more of my allowance than a quick question?**

You are right. In Unified Claude, the feature on Team plans that puts chat and Claude Cowork in one conversation, every conversation begins as a chat, but not every conversation draws the same amount. Anthropic's changelog states that tasks that run code or work with files can use more of a member's seat allowance than a quick chat. Those are the tasks Claude continues in the cloud before returning the finished work. If your organization has turned on usage credits, work past your allowance is billed at standard rates, subject to any organization-wide spend limit.